Tim Novikoff, founder of the elementary-school AI tutoring platform Super Teacher, described in Anthropic's case study what building such a product involves. "Creating an AI tutor requires two key components: building a platform for automated instruction at scale, and developing educational content for that platform," he said. Super Teacher uses Claude on both sides of that division, for platform development and for educational content creation.